A sandbox image of your own making needs a particular way of launching its worker once sandbox traffic passes through the egress gateway of self-hosted Claude Managed Agents. The gateway, which ships in the release archive as `cma-egress`, proxies everything that sandboxes send to the internet and makes environment variable credentials possible. Check how your image starts the worker as part of turning the gateway on: the worker has to be started through `cma-with-egress`.